Reading a head-to-head result as a like-for-like test requires matched settings, and Anthropic's 79-task Haiku comparison from October 2026 did not match them. No output limit and no thinking setting went out for either model, which handed control of thinking to Claude Managed Agents' own per-model settings. Claude Haiku 4.5 ended up using thinking on 22% of requests, while Claude Haiku 5.5, running at effort `medium`, used it on 59%. The pass rates and costs describe the two models as Claude Managed Agents serves them.